**Q: If we switch on Enterprise Frontier Safeguards for a workspace, does Anthropic's team still look at what gets flagged?**

No. On Claude Platform, turning on Enterprise Frontier Safeguards (EFS) for a workspace turns off Anthropic Human Review. Human Review is the process in which an Anthropic team reviews what safety monitoring finds. The change applies equally to a workspace that you create with EFS selected and to an existing workspace where you enable EFS later. Turning Human Review off has a wider effect too: it ends Claude Code data sharing in the Development Partner Program for your whole organization, so check that before you enable EFS.